An operations director sees a press marked as poor on the floor map and wonders whether that is happening right now, and what threshold produced the rating.

The caption answers both. In the Claude for Manufacturing artifact style guide, the caption under the floor schematic (the redrawn map of the plant's floor) names the density mode and the active OEE cutoffs. It also carries two notices: "State as of the last export, [timestamp]. Not live." and "Positions are approximate." The guide's example:

```html
<figcaption>Full view · good at or above 75%, poor below 60% (defaults, not confirmed for this plant) · State as of the last export, Aug 31, 2026 23:00. Not live. Positions are approximate.</figcaption>
```

From a caption like this one, the director learns that the state dates from the last export and that the cutoffs are defaults not confirmed for the plant.